**Our organization's policy isn't loading in Claude Code. How do I find out why? Also, how long does it wait when the API sends back no headers?**

Check `/status` or run `claude doctor`. Claude Code 2.1.261 added an "Organization policy" line to both, and it says why your organization's policy could not be loaded. One example cause is a proxy that doesn't pass the endpoint through.

On the second question, 2.1.261 improved handling of the case where the API sends no response headers. The retry waits up to `API_TIMEOUT_MS`, which is 10 minutes by default, instead of another 3 minutes as it did before. The messages shown also say what to change.